# Questions and Answers on Claude Code Command Frontmatter

These answers follow `frontmatter-reference.md` from the plugin-dev plugin in `anthropics/claude-plugins-official`. Frontmatter is the optional YAML metadata that opens a slash command file.

**Does a command need frontmatter?**
No. A prompt alone, such as "Review this code for common issues and suggest improvements.", is a working minimal command. The next step up adds only a description:

```markdown
---
description: Review code for issues
---

Review this code for common issues and suggest improvements.
```

**Which habits does the reference recommend?**
It lists seven: start minimal and add frontmatter only when needed; always document arguments with `argument-hint`; restrict `allowed-tools` as far as still works; take `haiku` for speed and `opus` for complexity; reserve `disable-model-invocation`, which makes a command manual-only, for when it is necessary; keep descriptions clear so that commands are discoverable in `/help`; and test thoroughly that the frontmatter works as expected.

**What commonly goes wrong?**
Three errors are named. Invalid YAML syntax is fixed by validating it. The other two look like this:

```yaml
allowed-tools: Bash  # ❌ Missing command filter
```
```yaml
model: gpt4  # ❌ Not a valid Claude model
```

For the first, write the `Bash(git:*)` format. For the second, use `sonnet`, `opus` or `haiku`.

**What should be verified before a commit?**
Six points: the YAML has no errors, the description stays under 60 characters, `allowed-tools` is in the proper format, any `model` given is a valid value, `argument-hint` agrees with the positional arguments, and `disable-model-invocation` is used appropriately.